Batch processing with Claude's Message Batches API stores request data and response data for up to 29 days. The period is measured from the creation of the batch, which is its `created_at` time, and not from `ended_at`, the time at which processing finished. Both halves of the exchange are covered: the Messages requests that were submitted and the responses that were generated for them.